Whether PHP code may write `model:`, `maxTokens:` and `messages:` as named arguments in a streaming Claude API call depends on the installed release of the Anthropic PHP SDK. From v0.5.0 onward, `$client->messages->createStream()` accepts them. Releases up to and including v0.4.0 followed another convention, in which every argument went into one array called `$params`. A project still on such a release can upgrade with `composer require "anthropic-ai/sdk"`.